**In what order do I create things for a lead agent with a helper? And must both use the same model?**

Subagent, lead agent, session. In Claude Managed Agents (beta), the lead's `predefined_agents` list refers to the subagent by ID, so the subagent has to exist first. The models can differ. Suppose `research_agent` was already created with `claude-haiku-5-5`; this Python puts a `claude-opus-5-6` lead above it and starts a session:

```python
lead_agent = client.beta.agents.create(
    name="lead",
    model="claude-opus-5-6",
    tools=[{"type": "agent_toolset_20260401"}],
    multiagent={
        "type": "multiagent_20261001",
        "subagents": {
            "type": "enabled",
            "predefined_agents": [{"type": "agent", "id": research_agent.id}],
        },
    },
)

session = client.beta.sessions.create(
    agent=lead_agent.id,
    environment_id=environment.id,
)
```

The session references the lead agent. On Amazon Bedrock, the `multiagent` block takes only the `coordinator` type, so `multiagent_20261001` isn't available there.